**I planned to strip `<session-context>` blocks with a regex before reviewers see a transcript. Any downside?**

My thinking is that they're Anthropic boilerplate. These are Claude Tag sessions from the Compliance API remote session endpoints, on Claude Enterprise.

**Answer:** You could end up hiding text that a user wrote. Anthropic does use `<session-context nonce="...">` for session instructions and context, and `<system-note>` for notes to Claude, in Claude Tag and the new projects experience. Nothing stops a person from typing the same tags into a message, however, so the tags alone don't prove authorship. A strip rule would let anyone keep text away from reviewers by wrapping it in those tags. Include the text between the tags in both automated scans and manual reviews.